Priyanka maintains a support agent that saves notes about customer preferences as it works. One morning the notes look different from last week, and she wants a record of every time something was added, changed or removed.

The Claude API has a beta endpoint for this, List Memory Versions. A memory store holds an agent's memories, and each creation, modification or deletion of a memory is recorded as a version. She sends a GET request to:

```
https://api.anthropic.com/v1/memory_stores/{memory_store_id}/memory_versions
```

The one path parameter, `memory_store_id`, is the ID of the store whose history she wants, and it starts with `memstore_`. For a store with the ID `memstore_01Wf3kQ8tZxB2mVr7HcJ4aNd`, that value goes between `memory_stores/` and `/memory_versions`. Results come back newest first, so the most recent change is at the top of the list.